The vendor-agreement-review skill in Anthropic's commercial-legal plugin gives Claude two offers to make when a data processing agreement (DPA) is incorporated by URL. One is to route it to `/privacy-legal:dpa-review`, provided the privacy-legal plugin is installed. The other is to fetch and read it inline before finishing the data-protection analysis in Step 3, the term-by-term comparison. The skill says `/privacy-legal:dpa-review` catches subprocessor, standard contractual clause (SCC) and breach-notification issues that vendor-agreement-review only flags at the gate.